After two weeks of nightly runs, Tomás opened the folder where his grant-tracking agent stores its notes. He found `deadlines.md`, `deadlines_v2.md`, `deadline_notes_new.md` and several more, each repeating part of the others.

The folder is the `/memories` directory of Claude's memory tool (`memory_20250818`) in the Claude API, where an agent saves notes that persist from one session to the next. When the files there become cluttered, the remedy is an added instruction about upkeep. Tomás can give the agent this wording:

```text
when editing your memory folder, always try to keep its content up-to-date, coherent and organized. You can rename or delete files that are no longer relevant. Do not create new files unless necessary.
```

The instruction permits renaming and deleting, and it discourages new files. Its purpose is to stop `/memories` from piling up half-overlapping notes across sessions.